**Renamed one input field on my `issue_refund` tool in Claude Managed Agents, and now refunds go through with no approval step. I never touched permissions. What happened?**

The update removed the policy. In Claude Managed Agents, an update replaces the whole `tools` list, so the definition you sent became the complete definition of that tool. You sent it without `permission_policy`, and it went back to the default, `always_allow`, with no warning. Repeat an `always_ask` or `auto` policy in every update that sends the tool:

```json
{
  "tools": [
    {
      "type": "custom",
      "name": "issue_refund",
      "description": "Refund an order and mark it refunded.",
      "input_schema": {
        "type": "object",
        "properties": {
          "order_id": { "type": "string", "description": "Order to refund" }
        },
        "required": ["order_id"]
      },
      "permission_policy": { "type": "always_ask" }
    }
  ]
}
```